`ClientOptions.ExtraHeaders` in the Claude C# SDK holds additional HTTP headers as name and value pairs. When the `ClientOptions` object is passed to the `AnthropicClient` constructor, each of those headers is sent on every request that the client makes. The program below includes `using Anthropic.Core;` and sets the `anthropic-workspace-id` header to a placeholder id.

```csharp
using System.Collections.Generic;
using Anthropic;
using Anthropic.Core;

AnthropicClient client = new(new ClientOptions
{
    ExtraHeaders = new Dictionary<string, string> { ["anthropic-workspace-id"] = "wrkspc_..." },
});
```